**Shared text formatting of charts 03, 04 and 28**

Charts 03 (revenue by product), 04 (revenue by geography) and 28 (DCF, or discounted cash flow, sensitivity) are mandatory charts in Task 4 of the initiating-coverage skill, in the equity-research plugin of Anthropic's `anthropics/financial-services` repository. They share bold 12-point axis labels, a bold 14-point title numbered "Figure N - ..." with `pad=20`, and a 9-point italic gray source line. The revenue charts use the template "Source: Company data, [Firm] estimates", while the heatmap uses "Source: [Firm] estimates".

```python
ax.set_title('Figure 4 - Revenue by Geography (2020-2029E)',
             fontsize=14, fontweight='bold', pad=20)

fig.text(0.12, 0.02, 'Source: Company data, [Firm] estimates',
         fontsize=9, style='italic', color='gray')
```